What changed between last month's release of the in-house add-on and this one? A surveying firm's developer wants to compare files for the plugins used in its Claude Enterprise organization without chasing their authors.

The Admin API's Plugins API has read endpoints for this, and a Compliance Access Key with `read:compliance_org_data` can call them while the Compliance API is on. The key can list plugins and retrieve one, list a plugin's versions, retrieve a version, and download a version's files. Downloading two versions gives the developer something to diff. The same key can list a plugin's installation settings and shares, list plugin marketplaces, and retrieve a marketplace.

For capacity planning, these calls count against the Admin API's rate limits, even though a Compliance Access Key makes them. They don't count against the Compliance API's limits. Each call reads one organization.